A Bedrock integration built on the Converse API has no way to send Claude a system message once the conversation is underway. InvokeModel does allow it, though not for older Mythos models or ARN-versioned models, so its coverage is smaller than the feature's full model list. These limits sit inside an otherwise generally available feature, mid-conversation system messages, offered on Amazon Bedrock, Vertex AI, Microsoft Foundry, Claude Platform on AWS and the Claude API.